# Questions and answers: the self-hosted Agent Proxy for Claude Tag

**What is it?**
It is a proxy that your organization runs in its own network. It carries the outbound traffic of sessions in a self-hosted environment, where sessions run on runners inside your network.

**Is it the same as Agent Proxy?**
No. Anthropic operates Agent Proxy for Anthropic-hosted environments. The self-hosted Agent Proxy is a separate component that you operate.

**What does it do with a request?**
For the requests it checks, it asks Anthropic how to handle them. It adds credentials for the request's host and forwards the request from your network.

**What is its release status?**
It is in public beta. Check its documented limits before setting one up.

**Does running it keep session content away from Anthropic?**
It doesn't. With the proxy or without it, what Claude reads and writes in a session reaches Anthropic, such as in the session's transcript.

**Can Anthropic keep a record of requests that pass through it?**
For Claude Tag sessions and for the sessions and routines they start, Anthropic can keep network events for requests through the proxy. This happens on a best-effort basis.

**What decides which credentials a Claude Tag channel session may use?**
An admin's placement of access decides it. A channel session is limited to access applied to the channel itself, to the channel's workspace, to all of Slack (the **Slack** page), or through a channel rule, which is a bundle of access that an Owner applies to a channel name pattern. Access applied anywhere else in the organization is invisible to the session, and a request from the session's sandbox can't carry a credential that doesn't apply to its channel.